A user who already has a popup builder can take the popup design and copy from a Claude marketplace plugin and use them there, and a user who wants Poptin can optionally have the result prepared for it. Both paths are described in the listing for Popups Design & Copy - Automations.app.